**Design note: service accounts and issuers for an internal identity provider**

*Context.* Our inference workers get their JWTs from an OIDC identity provider that runs on a private network. We will connect them to the Claude API through Workload Identity Federation (WIF), provisioning resources with the Admin API, the Python SDK and an OAuth token with the `org:admin` scope.

*Identity.* A service account is the non-human identity behind a federated token, and it carries an `svac_` ID. Ours is created with the `developer` organization role:

```python
client = anthropic.Anthropic()

service_account = client.organization.service_accounts.create(
    name="inference-worker", organization_role="developer"
)
```

The response is the new account. It includes `id`, `name`, `organization_role`, `created_at` and a `type` of `"service_account"`, so we record the `id` directly from it.

*Trust.* A federation issuer, identified by an `fdis_` ID, registers the identity provider with our organization. Its `jwks` field is a union discriminated by `type`, and it determines where Anthropic gets the provider's signing keys. We considered all three variants:

| Value | Intended for | Our verdict |
| --- | --- | --- |
| `{"type": "discovery"}` | Providers serving `/.well-known/openid-configuration` at the issuer URL | Rejected, provider is private |
| `{"type": "explicit_url", "url": "..."}` | Naming a JWKS endpoint directly | Rejected, provider is private |
| `{"type": "inline", "keys": [...]}` | Providers that the public internet cannot reach | Chosen |

*Lifecycle.* An audit job loops over `client.organization.service_accounts.list(limit=20)` and prints each ID and name. When a worker is retired, we pass its ID to `client.organization.service_accounts.archive("svac_...")` and log the `archived_at` value that comes back on the object.